Claude Code's reference dev container configuration, kept in the `anthropics/claude-code` repository, is made of three files: `devcontainer.json`, `Dockerfile`, and `init-firewall.sh`. Together they demonstrate one way of combining the CLI, the egress firewall, persistent volumes, and the shell. All three are optional for anyone who installs Claude Code into their own dev container with the Claude Code Dev Container Feature.